**Hosts a Claude Code cloud session reaches outside its allowlist**

A host can be absent from **Allowed domains**, or the environment can be at **None**, and a Claude Code cloud session may still connect to it. One cause is that the host is listed on one of the environment's network secrets, which makes it reachable at every network access level. This doesn't cover the hosts that never get the secret. In an organization with the unified HIPAA configuration applied, listing the host on a network secret isn't enough until an Owner allows that host.